**Q: I've heard that whatever I tell privacy-legal during onboarding is locked in for good, so I'd better get it perfect. Is that so? And what does the plugin keep track of?**

No, nothing is locked. The orientation in the cold-start-interview skill of privacy-legal (anthropics/claude-for-legal) states: "Everything you answer can be changed later." The setup interview learns how you work and writes it into a plain-text file that the plugin reads every time.

According to the same orientation, the plugin maintains three kinds of material. The first is your practice profile, made up of your DPA (data processing agreement) playbook, your PIA (privacy impact assessment) house style and your regulatory footprint. The second is a processing-activity register. The third is the per-activity PIAs and DPA reviews.